Having finished the Chief of Staff breakout in Anthropic's agent-sdk-workshop repository, Rafael, a startup's first engineering hire, wants to study a bigger version of the same idea. His agent handles calendars, briefings and drafts, and he is curious how one would be built that also works with financial numbers.

The next step is in a different repository, `anthropics/claude-cookbooks`. It contains a `chief_of_staff_agent` example at the path `claude_agent_sdk/chief_of_staff_agent`, which is more elaborate than the workshop exercise. The example has financial modeling sub-agents, meaning helpers that the main agent can delegate to, and it also has compliance checks. The workshop recommends it as worth studying afterward, and Rafael can find it here:

```text
https://github.com/anthropics/claude-cookbooks/tree/main/claude_agent_sdk/chief_of_staff_agent
```